"Retrieval failure" is the third failure mode of analytics agents listed in Anthropic's article "How Anthropic enables self-service data analytics with Claude", dated June 3, 2026. It describes the case in which the right information may actually be in the data model and properly annotated, yet the agent simply doesn't find it. The cause the article gives is the vastness of the search space. It appears alongside concept-to-entity ambiguity and data staleness.